**Q: I heard Claude Code switched its default model to Sonnet 5 at some point. Which version was that, and what came with it?**

That happened in Claude Code 2.1.197, which introduced Claude Sonnet 5 and made it the default model in Claude Code. The release notes described it as having a native 1M-token context window and promotional pricing of $2/$10 per Mtok (million tokens) through August 31. Getting access required updating to version 2.1.197. A follow-up change arrived in 2.1.201: Claude Sonnet 5 sessions stopped using the mid-conversation system role for harness reminders. Anthropic's announcement of the model was linked at https://www.anthropic.com/news/claude-sonnet-5.